`traceparent` is joined by a second forwarded header in self-hosted Claude Managed Agents 0.20.0. When you export traces, the server also passes along the caller's `tracestate` header, which differs from the behavior of 0.18.0. Any MCP server or model gateway of yours that rejects unknown headers should be configured to allow `tracestate`. The change applies only to deployments that export traces.